**Q: Asana's audit trail endpoint is an Enterprise feature, correct? What can I filter on?**

Correct. The asana-api skill in Anthropic's claude-tag-plugins repository lists `GET /workspaces/{workspace_gid}/audit_log_events` as the organization audit trail and marks it as Enterprise. It accepts six params: `start_at`, `end_at`, `event_type`, `actor_type`, `actor_gid` and `resource_gid`. The last two take gids, the string identifiers that the Asana REST API uses for its objects.

One paging behavior matters when you write a client. The endpoint streams via `next_page` even when it is momentarily empty, so a response with no events can still carry a `next_page` value to follow.